An onboarding wizard sold by a network-management vendor offers every customer a button to sync office addresses to Claude. For some customers the button can never work, and the wizard should explain why.

The IP allowlist Admin API (beta, header `admin-ip-allowlist-2026-10-22`) signals these cases distinctly:

- 403 or 404: a cloud platform manages the organization, and the endpoints aren't available there.
- 400 `organization_type_not_supported`: the type isn't served, such as an organization no longer on Claude Enterprise. Use a credential from a Claude Console or Claude Enterprise organization.
- 403 `ip_allowlist_changes_disabled`: Anthropic sets the list, so it can be read but not replaced. Contact Anthropic support.
- 403 `sandbox_egress_restricted`: the request came from a Claude sandbox with restricted network access. Send it from outside the sandbox.

For `ip_allowlist_changes_disabled`, the wizard can still show the list in read-only form.